**Q: I want to try the Verification Test from Claude Academy's Next Token Prediction lesson. Can I use any topic I'm curious about, and what do I prepare?**

Curiosity isn't enough; pick a domain where you are the expert. The exercise tests whether an AI model fabricates details, and you need the expertise to verify what comes back. Choose the task from your task list where you are most confident in your knowledge. Then write down five specific, checkable facts from that domain, such as a person's job title, a publication date, a statistic, a product specification, a direct quote or a URL. Each should be something you know to be accurate and can confirm independently.